**Troubleshooting webhook-triggered self-hosted workers (Claude Managed Agents beta, Python SDK)**

These entries concern a Python handler that receives Anthropic webhooks and runs queued work items, the units of session work that a self-hosted worker claims.

**Deliveries get 401.** The usual handler returns that status when `client.beta.webhooks.unwrap(raw.decode(), headers=headers)` raises `standardwebhooks.WebhookVerificationError`. Confirm the webhook signing key on the host. If `standardwebhooks` cannot be imported, install the `anthropic[webhooks]` extra.

**Deliveries get 200 "ignored" and nothing runs.** That response comes from this filter, which lets only one event type start queue processing:

```python
if event.data.type != "session.status_run_started":
    return {"status": "ignored"}, 200
```

**Work stops when a delivery times out.** Put the work in a task from `asyncio.create_task` and wait on it with `await asyncio.shield(task)`. A dropped or timed-out delivery then leaves the item running. Answer 503 "shutting down" on `asyncio.CancelledError` and 200 "ok" on completion.

**Memory stores are not mounted.** `handle_item()` requires the item's per-session secret for mounting. A handler that claims its own items passes `work_secret=work.secret`. The argument is `workSecret` in TypeScript and `WorkSecret` in Go. Workers that poll with `run()` (Go: `Run()`) already have it.

**The shutdown routine is slow to start after SIGTERM.** Uvicorn waits for open requests before it runs the ASGI lifespan shutdown, where your routine should be awaited (after `yield` in a FastAPI lifespan). The `--timeout-graceful-shutdown` flag bounds that delay.